`allowedHosts` in the Java and PHP SDKs, `AllowedHosts` in the C# and Go SDKs, and `allowed_hosts` otherwise all name one setting: the hosts that a Claude Managed Agents (beta) environment allows. When a 403 in a `limited` cloud sandbox names a blocked host, check which hosts the environment allows. Claude API sandbox-restriction errors, such as messages beginning `Requests sent from a sandbox with restricted network access`, are a different kind of failure. Adding hostnames does not fix them, and those calls have to move out of the sandbox.